**It's listed under beta, so I assume I'm required to send a beta header when creating a service account?**

The header isn't mandatory. The Claude API's Create Service Account endpoint (`POST /v1/organizations/service_accounts`) lists two headers, and both are optional: `anthropic-version`, which is a string, and `anthropic-beta`, which is an array of AnthropicBeta values. The reference example sends `anthropic-version: 2026-10-21` and omits `anthropic-beta` entirely. What you can't skip is authentication: the request needs an OAuth access token with the `org:admin` scope, sent as a bearer token in the `Authorization` header. Admin API keys are not accepted.